Discovery problems with an Agent Skill can come from grammar: text that speaks as "I" or addresses "you" brings an inconsistent point of view into the system prompt. Both "You can use this to process Excel files" and "I can help you process Excel files" have this flaw, whereas "Processes Excel files and generates reports" does not. The text in question is the Skill's `description`, which gets injected into Claude's system prompt, and the rule for it is third person in every case.